Playground, the Claude Console tool once called Workbench, shows two things for each run: the full SDK request and the API response. Anthropic says that because both are displayed, what works in Playground carries straight into the user's code. A user can therefore try a model or an API feature first and see the request behind the result.